Seven tools whose names begin with `get_my` sit near the top of a 24-tool list on the Claude marketplace, following `about_ringcentral_mcp_tools`. They are `get_my_sms_thread`, `get_my_phone`, `get_my_message_detail`, `get_my_communication_inbox`, `get_my_call_recording_metadata`, `get_my_call_insight` and `get_my_call_activity`. All 24 belong to RingCentral Phone, the plugin for handling personal RingCentral communications in Claude.